Adding a second workspace on Claude Platform on AWS through Terraform is a two-step job. One configuration creates the workspace, which ends up in whatever region that configuration's Anthropic provider block has as `aws_region`. After that apply finishes, another configuration carries the new workspace's ID in its own provider block and works there. The Anthropic Terraform provider resource that does the creating in the first step is `anthropic_workspace`, used with `platform = "aws"`.